**Got an ID that looks like `server-side-fallback-2026-07-01`. JSON body or somewhere else? Calling the Claude API with cURL.**

That string is a beta feature ID, and it belongs in a request header named `anthropic-beta`. The Claude API requires this header whenever a request uses a beta feature, so write it next to your other `-H` lines:

```bash
-H "anthropic-beta: server-side-fallback-2026-07-01"
```

Your particular ID is for refusal fallbacks, a beta feature in which the API re-runs a request on a fallback model after safety classifiers decline it on `claude-fable-5-2`. The feature's own parameter, `fallbacks`, goes in the JSON body, while the ID goes in the header. Refusal fallbacks are unavailable on Amazon Bedrock, Vertex AI and Microsoft Foundry, and the Batches API rejects the parameter.